**One requirement beyond the project tag setup**

Access, a tag key and an Analytics API key are what a report by project tag needs, and they carry over unchanged. The extra requirement is a tag that members are able to put on chats and sessions. No project has to be tagged at all. With those pieces in place, an eligible Claude Enterprise organization can ask the Usage and Cost Analytics API for the beta report that includes chat and session tags.